**New to Anthropic's SDK here. When a Claude API call fails, what information does the error give me?**

With a current SDK, you get three things: the API's error code, its message, and its details. Anthropic added error codes to the SDK on November 4, 2026, and from that release each API error carried all three. The stated purpose was to let code handle one cause of an error without parsing the response body.

The release also gave each error code its own exception class, or a constant in Go. One condition applied: using error codes required updating to the latest version of the SDK. If a tutorial or an existing project pins an older SDK release, upgrade it before relying on these values.